`EmailSyncService` is the TypeScript class in the Listeners specification of the email-agent demo (anthropics/claude-agent-sdk-demos) that connects email syncing to listeners, which are scripts that run when an event such as an incoming email occurs. Its constructor creates an `EmailAPI` instance and then builds a `ListenersManager`, imported from `../ccsdk/listeners-manager`, with two arguments: that `EmailAPI` instance and a notification callback.

```typescript
import { ListenersManager } from "../ccsdk/listeners-manager";
import { EmailAPI } from "./email-api";

// inside class EmailSyncService
constructor() {
  this.emailApi = new EmailAPI();

  this.listenersManager = new ListenersManager(
    this.emailApi,
    (notification) => this.broadcastNotification(notification)
  );
}
```